Hand-editing the version is ruled out because release automation writes it. In a repository without `.version-manifest.json`, commit subjects are what automation uses to produce `CHANGELOG.md` and the version files, so manual changes get overwritten or conflict with the release PR. Where pull requests add changelog entries instead, a maintainer can choose the next version with a one-line file containing a number above the current one, for example `2.0.0`. The anthropic-sdk-typescript `CLAUDE.md` identifies that file as `.changelog/version`.